Developers who want prompt caching on the Claude API without choosing a block by hand have an automatic option in the Anthropic Ruby SDK. The marker can be placed for them on whichever cacheable block comes last. To get this behavior, pass `cache_control:` at the top level of `messages.create` and leave it out of the individual blocks.

```ruby
client.messages.create(
  model: :"claude-opus-5-6",
  max_tokens: 16000,
  system_: [{ type: "text", text: long_system_prompt }],
  messages: [{ role: "user", content: "Summarize the key points" }],
  cache_control: { type: "ephemeral" }
)
```